A gardening app has a chat helper for beginners, who often write things like "I think I killed my basil by loving it too much." Running on Claude Opus 4.8, the helper goes straight to drainage and watering. The advice is useful, but testers call it brisk, and the brand is meant to feel like a friendly neighbor.

By default Claude Opus 4.8 tends to be direct and opinionated, with minimal validation-forward phrasing, meaning it spends few words affirming the user first. A product with a warmer or more conversational voice can ask for that voice in its prompt:

```text
Use a warm, collaborative tone. Acknowledge the user's framing before answering.
```

The first sentence sets the tone. The second asks Claude Opus 4.8 to recognize how the gardener described the problem before it moves on to the fix.